When SharePoint reports no label for a file, Claude's Microsoft 365 connector can read it even though its Microsoft Purview label is on the blocklist. To avoid this, a Microsoft 365 admin enables co-authoring for files with sensitivity labels and PDF support, adding video support where videos carry labels. A Multi-Geo tenant needs `Set-SPOTenant -EnableAIPIntegration $true` run in every geo location. Any label meant to be blocked on email must have emails in its scope in Purview. These settings prepare a tenant for sensitivity label blocking, in beta for Enterprise plans.